**Can TestDino's `list_sessions` only filter by assignee? I need to narrow exploratory sessions down to one release.**

Assignee is only one of six ways to narrow the results. According to the testdino-sessions skill in the TestDino plugin, the `list_sessions` tool discovers exploratory testing sessions by state, status, session type, assignee, release or tags. Finding the sessions for a release is therefore supported, as is finding them by tag or by session type. In the skill's preferred flow, `list_sessions` is the discovery step, and `get_session` is the tool for inspecting a single session in detail after you have located it.